The postmortem template at a bakery-ordering voice assistant closes an incident at "infrastructure fixed." A three-hour outage of its Amazon S3 bucket shows why that ending comes too early.

That bucket is customer-owned storage for Enterprise Frontier Safeguards (EFS), in beta on Claude Platform, and it holds the workspace's Sealed Safety Data. Repairing it doesn't bring back the missed data automatically. Anthropic has to run a recovery once the bucket is restored, and success isn't guaranteed, so some data can still be lost.

The revised procedure has three parts. Restore the bucket as quickly as possible. Once Anthropic has been unable to write for more than about an hour, notify the Anthropic account team at once. Notify them a second time when the bucket is working again.